When a streamed reply looks odd, the backend lead at a tutoring startup wants a log line that identifies the exact call to Claude and the workspace that it went through. His Ruby code currently digs through the full set of response headers to find those two values.

The Anthropic Ruby SDK has direct accessors on `MessageStream`, the object returned by `client.messages.stream`. `request_id` returns the `request-id` response header of the streaming request, and `workspace_id` returns the `anthropic-workspace-id` response header. Each method returns `nil` if its header is absent, so his log line has to allow for a missing value.

```ruby
stream = anthropic.messages.stream(
  max_tokens: 1024,
  messages: [{role: :user, content: "Explain fractions simply."}],
  model: :"claude-sonnet-5-6"
)

puts("request=#{stream.request_id || "none"} workspace=#{stream.workspace_id || "none"}")
```